From a shell, a workspace rate-limit override on the Claude API can be written with one curl command against `api.anthropic.com`. `$WORKSPACE_ID` holds the workspace's ID, `$RATE_LIMIT_ID` holds the `id` of the organization's rate-limit entry, and `$ANTHROPIC_API_KEY` holds the key. Here the `fast_itpmca` override becomes 0 through the Set Workspace Rate Limits endpoint:

```bash
curl https://api.anthropic.com/v1/organizations/workspaces/$WORKSPACE_ID/rate_limits/$RATE_LIMIT_ID \
    -H 'Content-Type: application/json' \
    -H 'anthropic-version: 2026-10-21' \
    -H "Authorization: Bearer $ANTHROPIC_API_KEY" \
    -d '{"limits": [{"type": "fast_itpmca", "value": 0}]}'
```